The Excel Output Spec of the tabular-review skill, part of the corporate-legal plugin in anthropics/claude-for-legal, names a preferred way to create the review workbook. When Claude in Excel or the Office agent is available, it tells Claude to build the workbook directly in Excel through the Office agent. The spec gives three reasons: this path preserves formatting, lets the reviewer work in their native tool, and supports the cell-comment pattern natively.